# The path of one delivery: a failed credential refresh in Managed Agents

Follow a single Claude Managed Agents webhook, a signed POST from Anthropic about a state change, from the moment it is raised to the response that a Python Flask server sends back.

**Stage 1: eligibility.** A vault credential fails to refresh, which produces an event whose `data.type` is `vault_credential.refresh_failed`. An endpoint receives only the types it subscribes to, so this type must have been selected at registration. The registered URL uses HTTPS on port 443 with a publicly resolvable hostname, as registration requires.

**Stage 2: verification.** The route passes the request to the SDK inside a `try` block.

```python
try:
    event = client.beta.webhooks.unwrap(
        request.get_data(as_text=True),
        headers=dict(request.headers),
    )
except Exception:
    return "invalid signature", 400
```

Two checks happen here. The signature must be authentic, and the payload must be fresh: `client.beta.webhooks.unwrap()` rejects anything more than about 5 minutes old. When verification raises, the route answers 400 and goes no further.

**Stage 3: duplicates.** The route compares `event.id` with the IDs it has already handled. A retry repeats the ID, so a match ends the request with `"", 204`.

**Stage 4: dispatch.** A new event is routed by its type.

```python
data = event.data
match data.type:
    case "vault_credential.refresh_failed":
        alert_oncall(data.vault_credential_id)

return "", 204
```

The field `data.vault_credential_id` tells the handler which credential was affected. The function `alert_oncall` is application code that passes that ID to the engineer on call.

**Stage 5: acknowledgement.** The empty 204 response closes the exchange. It comes after the `match` block, so it is sent whether or not a `case` matched.